# Worked example: making a Linux SSH host require the Claude Code sandbox

A team uses Claude Desktop SSH remote sessions on a shared Linux build host that lacks the sandbox dependencies. The Claude Desktop policy asks for a sandbox and sets `sshHostSandboxUnavailable` to `refuse`, but sessions keep starting. No server-managed or gateway settings apply.

**Step 1: read the host's Claude Code managed settings.** They contain these values:

```text
parentSettingsBehavior    = "merge"
sandbox.failIfUnavailable = false
```

Merging doesn't let the Claude Desktop policy win a conflict. Values in the host's managed settings take priority over the policy's values even under `"merge"`, as do server-managed settings and a gateway's `code` settings. A `false` for `sandbox.failIfUnavailable` or `sandbox.enabled` can therefore let sessions run despite `refuse`.

**Step 2: change the value.**

```text
parentSettingsBehavior    = "merge"
sandbox.failIfUnavailable = true
```

This pair keeps Claude Code from starting on a host that is missing a dependency or whose operating system has no sandbox. The requirement works together with the Claude Desktop policy, on the condition that no server-managed or gateway settings apply.

**Step 3: check settings files before installing the dependencies.** Once a sandbox starts where none ran before, any `true` for `sandbox.autoAllowBashIfSandboxed` in a user's, a project's, or a local settings file on the host takes effect. Outside Auto mode, sandboxed Bash commands then run with no prompt, even past an ask rule that covers all of Bash. The team searches those files for the key and then installs the dependencies.